In its internal notes, a furniture-assembly help app keeps a table of models with one merged cell across all rows: "nothing stored, per our agreement." A developer adding Claude Opus 5.6 wonders whether the cell can simply stretch one row further.

It can't be assumed. The app uses Claude Models on Google Cloud (Anthropic managed), the Claude API run by Anthropic through a Google Cloud project. That offering follows the Claude API's data retention policy, including the requirements specific to particular models.

The agreement in the notes is a zero data retention (ZDR) arrangement, and such an arrangement might not apply to every model. Covered Models, a group that includes Claude Opus 5.6, require 30-day data retention unless the organization qualifies to use them under ZDR. The new row should say 30 days until the Anthropic account representative confirms that the organization qualifies.